**Q: My very first request to Claude Models on Google Cloud (Anthropic managed) came back with a permission error. Where do I look?**

Check two things on the project you're calling. First, confirm that the `claude.googleapis.com` service is enabled there. Second, confirm that the caller holds `roles/claude.user` or `roles/claude.admin` on that same project. The read-only `roles/claude.viewer` doesn't cover sending messages.

This command grants the user role to a service account:

```bash
gcloud projects add-iam-policy-binding my-project-id \
  --member="serviceAccount:my-app@my-project-id.iam.gserviceaccount.com" \
  --role="roles/claude.user"
```

If you only just granted the role or enabled the service, wait briefly and retry, since either change can take a moment to apply.